**A tracer provider alone leaves Java tracing without a propagator**

Setting only a tracer provider on `OpenTelemetrySdk.builder()` yields an OpenTelemetry setup with no propagator, the component that carries trace context in request headers. OpenTelemetry for Java adds none when it is built in code. Tracing for the Anthropic Java SDK fills the gap with one more line in the builder chain, placed before `.buildAndRegisterGlobal()`:

```java
.setPropagators(ContextPropagators.create(W3CTraceContextPropagator.getInstance()))
```

That line registers the W3C trace context propagator, `W3CTraceContextPropagator`.